**Post-incident write-up: two weeks with no activity events**

*A fictional example for teams on Claude Models on Google Cloud (Anthropic managed).*

**Summary.** An engineer wrote a job to pull the Activity Feed through the API and found nothing recorded for the first two weeks after account setup.

**Cause.** The **Compliance API** toggle had been off during that period for the Anthropic organization that setup created. The Compliance API records no activity events while it's off.

**Recovery.** None was possible for the gap. Events that weren't recorded can't be recovered later, so switching the setting on didn't bring them back.

**Fix.** The setting is changed in the Claude Console. An administrator opened the Console, went to the Compliance page at `platform.claude.com/data-controls/compliance`, and switched the **Compliance API** toggle on.

**Other defects found in the job**

1. It sent requests to a base URL that included the workspace. The Activity Feed uses the base URL without the workspace, as do the Safety Cases API and the workspace, usage, cost and rate limit endpoints.
2. An early draft read an Admin API key from the environment. This offering supports no API keys of any kind, so the job now uses Google Cloud credentials.
3. A planned extension would call the Safety Cases API (beta). Among the three predefined IAM roles, that call, like usage and cost calls, is allowed only by `roles/claude.admin`.

**Follow-up.** The team added the offering's full set of compliance and data-handling features to its runbook for reference: the Compliance API setting, the Activity Feed, the Safety Cases API (beta), customer-managed encryption keys (CMEK) with Google Cloud KMS keys, zero data retention (ZDR) on request, and HIPAA readiness.